A Zoom Meeting SDK bot, as the Zoom plugin's Meeting SDK Bot (Linux) guide describes it, joins a meeting as a real participant and shows up in the participant list. Once in the meeting, it can access raw audio and video data. The guide names three uses for that data: recording, transcription and AI processing. The Zoom plugin is a partner-built Claude plugin in anthropics/knowledge-work-plugins.